**Rewriting "Sync records" before enabling automatic permissions**

"Sync records" leaves open whether a tool merely reads data or overwrites it. "Overwrite the customer's address in the CRM with the given value" names the change. In Claude Managed Agents the second wording is the one to give a custom tool (a tool your application executes) whose `permission_policy` is `auto`, since that policy relies on the tool's name and description. Review both before choosing `auto`.